**My CLAUDE.md and skills are pretty old and I suspect they were written with earlier models in mind. Does Claude Code have anything that reviews them?**

Run `/doctor prompt-audit`, which Claude Code 2.1.283 added; `/checkup prompt-audit` is another name for the same command. It goes through your CLAUDE.md files, skills, agents and commands looking for prompting patterns that were written for older models. The same release improved how `prompt-audit` treats Claude Code configuration. The top of the report now goes to stale paths, stale commands and instruction files that contradict each other, and the audit keeps any thinking keywords that Claude Code itself documents.